In Anthropic's Java SDK and Rust SDK, `client.beta().agents()` leads to agents in Claude Managed Agents, a feature that both SDKs support in beta. The parentheses matter: `beta()` and `agents()` are method calls.

```
client.beta().agents()
```

For Rust, the method signatures are listed in `api.md` in the `anthropic-sdk-rust` repository on GitHub.